A developer of an internal tool that sorts IT help-desk tickets keeps an inventory of everything that reaches the model on each call. His list held two items, his own instructions and the ticket text, and he wanted to know whether turning on reasoning added a third.

It does. While thinking is active (the feature in which Claude reasons through a problem before answering), the Claude API adds a system prompt that supports it. The API supplies this prompt itself, so it is not part of the text he wrote.

His inventory should therefore note the added system prompt for requests where thinking is active. For cost tracking, the token counts reported in the response's `usage` object, such as `input_tokens` and `output_tokens`, are the figures to record. The thinking share of the output appears in `usage.output_tokens_details.thinking_tokens`.